**Fields that appear only when you ask for a breakdown**

Olu built her database table from a sample reply that showed team and member columns on each project row. In production those columns stay empty, and she suspects a bug.

Nothing is broken. The sample response for the Claude API's Get Chat Project Usage endpoint (Claude Enterprise plan, `read:analytics` key scope) shows `rbac_group_id`, `rbac_group_name` and `user_id`, but all three are optional. They depend on the `group_by[]` query parameter:

- `user_id` is present only when the request grouped by `user_id`, as in `group_by[]=user_id`.
- `rbac_group_id`, the tagged RBAC group identifier (`rbac_group_...`), is present only when the request grouped by `rbac_group_id`.
- `rbac_group_name` appears alongside it when name resolution is available, and is null if the group was deleted or its name could not be resolved.

Group rows can sum above organization totals, because a user counts toward every group held during each covered UTC day.